The bookkeeper for a grant-finding service asks why usage logs show short-lived stored tokens when the developer requested only hour-long storage. The service lets Claude look up funding calls online.

With prompt caching, a Claude API response splits cache writes by lifetime under `usage.cache_creation`:

```json
{
  "usage": {
    "input_tokens": 2048,
    "cache_read_input_tokens": 1800,
    "cache_creation_input_tokens": 248,
    "output_tokens": 503,

    "cache_creation": {
      "ephemeral_5m_input_tokens": 148,
      "ephemeral_1h_input_tokens": 100
    }
  }
}
```

`ephemeral_5m_input_tokens` counts tokens written with the 5-minute lifetime, and `ephemeral_1h_input_tokens` counts those written with the 1-hour lifetime. Together they equal `cache_creation_input_tokens`: here 148 plus 100 makes 248.

The unrequested 5-minute writes have a likely explanation. Results of server tools such as web search are cached automatically, so `ephemeral_5m_input_tokens` can be above zero even though the developer never asked for such writes.